# Code review: a script that sends a question to Claude Code

The submitted script writes a question about a log file and pipes it to the Claude Code CLI in non-interactive mode (`-p`):

```bash
echo "/var/log/syslog keeps growing. What could cause that?" | claude -p --input-format stream-json
```

**Comment 1: the input format doesn't match the input.** The flag `--input-format stream-json` tells Claude Code that each message on stdin is one JSON line terminated by a newline. This script sends a sentence. `claude -p` already reads a plain-text prompt from stdin when the flag is absent, so delete the flag:

```bash
echo "/var/log/syslog keeps growing. What could cause that?" | claude -p
```

The mismatch also has a large-scale failure. The error `stream-json input carried over 256M characters with no newline` most often points to something other than stream-json on stdin, such as plain log output or a binary file.

**Comment 2: the leading slash is fine.** The author asked whether a prompt that begins with `/` is read as a command. When the first word is a path such as `/var/log/syslog`, Claude Code passes the prompt to Claude as a normal message. The same holds when the first word after the `/` starts with punctuation, like the `/--` that opens a Lean doc comment.

**Comment 3: don't test for `Unknown command` here.** The author proposed searching the output for that string to catch mistyped commands. Only an interactive terminal session answers that way. From v2.1.274, a `-p` run sends an unmatched `/` name to Claude as a normal message with a note that the command didn't run. A built-in command that can't run under `-p` is the exception: Claude Code replies that the command isn't available.